**What is `httpx2`? It turned up when I looked at version 1 of Anthropic's Python client, and I've never heard of it. Typo?**

No typo. `httpx2` is a maintained fork of `httpx`, and it is the library that the `anthropic` Python SDK 1.x uses to make its HTTP requests. The 0.x releases used `httpx` itself.

The swap matters in two places. First, look at modules containing `import httpx` or `from httpx`, since they may be handing `httpx` objects to the SDK. Second, check tools that work by patching `httpx`: mocking libraries such as `respx`, `pytest_httpx` and `vcr`, and instrumentation such as `HTTPXClientInstrumentor` or Sentry's `HttpxIntegration`. Those silently stop seeing SDK traffic after the move to 1.x.